`slack_channel_set_up_settings_refused` is an HTTP 400 error code of the beta Claude Tag API. It describes a request that set a Slack channel up for Claude Tag and whose `settings` was then refused. The setup is not undone: the channel stays set up, with every setting unset. The error's details have the type `BetaSlackChannelSetUpSettingsRefusedErrorDetails`.